# Routing Workflows in Applications Built on the Claude API

A routing workflow is a design pattern for applications built with the Claude API. The application sorts each incoming request into a category and hands it to a processing pipeline specialized for that category, instead of passing every request through one all-purpose prompt. The pattern exists because different kinds of user requests need to be handled in different ways.

A social media marketing tool that writes video scripts from a topic shows the difficulty. One user types "programming" and another types "surfing". The programming video calls for educational content, with clear explanations and definitions. The surfing video works better as entertainment, with a script that stresses excitement and visual appeal. One generic prompt cannot serve both of these requests effectively.

Routing divides the work into two steps:

1. **Categorization.** The application sends the user's topic to Claude and asks it to place that topic in one of a set of genres defined in advance.
2. **Specialized processing.** The application uses the returned category to pick the matching prompt template, which is a prompt written for one genre, and generates the content with it.

The central property of the pattern is that a given input travels down exactly one pipeline. It is not sent to all of them. The "surfing" request, once routed to the entertainment pipeline, never passes through the educational one. Since a pipeline receives only the requests of its own category, it can be highly optimized for that use case, and it can have its own workflow, its own prompts or its own tools.